**I've run Claude Desktop behind an LLM gateway for a while, and I treat `CLAUDE_CODE_MAX_CONTEXT_TOKENS` as a global override for every model's context window. A colleague says that's wrong. Who's right?**

Your colleague is. The variable changes the window in one case only: the session doesn't recognize the model ID and would assume 200K tokens for it. A routing alias on the standard model picker entry, with no `behavesAs` in its `inferenceModels` entry, is an example. A model ID that the session recognizes isn't affected. Neither is a session on the **1M context window** picker entry, which assumes 1M tokens for any model ID. If you want sessions to compact (summarize the conversation and continue) earlier on a natively 1M model that your provider serves with only 200K tokens, set the auto-compact window instead.